A marketing analyst who knows some Python wants to ask questions about campaign charts from a notebook, but she has never called Claude from code and doesn't know what to install first.

Anthropic's Python SDK is the starting point. The Claude Cookbook recipe on charts, graphs and slide decks, published March 3, 2024, installs the `anthropic` package, imports the `Anthropic` class, creates a client, and sends requests to the Claude API with `client.messages.create`. It passes three arguments: `model` set to `claude-sonnet-5-5`, `max_tokens` set to 8192, and `messages`, the list that holds her user message.

```python
# In a notebook cell: %pip install anthropic
from anthropic import Anthropic

client = Anthropic()
MODEL_NAME = "claude-sonnet-5-5"

def ask(messages):
    return client.messages.create(model=MODEL_NAME, max_tokens=8192, messages=messages)
```

For a chart question, the user message in `messages` contains a base64-encoded PDF in a `document` block and her question in a `text` block.